`claude-opus-4-6` is the oldest model that the CLAUDE.md of anthropics/claude-agent-sdk-typescript tells coding agents to use for workflow steps in auto permission mode; a newer model is also acceptable. Auto permission mode is set with `--permission-mode auto` in `claude_args`. The file gives the reason for the model requirement: "on an older one Claude Code falls back to its default permission mode."